**I assume Cainex back-tests changes by comparing output codes to the expected answer exactly. Correct?**

It doesn't use a string match, because a medical record can have more than one acceptable coding. In Anthropic's "The Claude Code guide for startups" (August 20, 2026), Cainex co-founder and CTO Uriah Israel said the check combines semantic matching against accepted sets with a judge that asks, "Is this a real error or just a different valid path," and Claude Code adds its own comparisons. The candidate change runs across a golden set (verified question-answer pairs) plus random samples, and regressions surface before anything ships. Back comes a short list of suggested edits, unresolved records and questions it wants answered. Israel said engineers therefore work on genuinely hard cases rather than the mechanical 80%.